Streaming, the progressive display of a reply while it is generated, can affect which model a Claude chatbot is able to use. More advanced models may come with higher base latencies, meaning longer processing times. Because text appears on screen gradually, the impact of that extra time on the user is mitigated, and in some cases this makes the more advanced model a workable choice.